**Order of operations for replacing a resource with deletion_protection = true**

*I need Terraform to replace an Anthropic resource that's protected. Can I flip the flag while making the change, and does the flag need any attention afterwards?*

The Anthropic Terraform provider needs the flag change in a separate apply, so a replacement takes three:

1. Set the argument below and apply with nothing else changed.

```hcl
deletion_protection = false
```

2. Apply the change that replaces the resource.
3. Set `deletion_protection = true` again and apply, so that the replacement is protected.

Destroying a protected resource starts the same way: apply `deletion_protection = false` on its own, and destroy the resource afterwards. Unprotecting and destroying or replacing can't be combined into one step.